**Q: /math-proof:siege commit step: how many verification queries, and how does the draft get into them?**

Exactly one. In the siege skill of the math-proof Claude Code plugin, the SELECT BRIEF has the judge write a single verify query, `DIR/r3_verify.md`, alongside the commit queries that ask workers for full proofs of chosen routes. DIR is the run directory. The verify query has to contain the complete current draft proof, since the worker answering it sees only the query file followed by the problem statement. The brief also fixes how the text gets there: the judge copies it in full from `DIR/proof.md` with the shell command `cat` and does not retype it.